Luis figured the uninstall would shut the app down for him, so he didn't plan to bother the analysts still working in Claude on a shared Windows server.

It won't. When the standard Claude Desktop on third-party (3P) package is replaced with the offline package of the same version, the removal leaves an open app running, and provisioning the offline package then fails. Each signed-in user has to quit first with **☰ > File > Exit**. Luis confirms it by listing the `claude` processes:

```powershell
Get-Process -Name claude -ErrorAction SilentlyContinue
```

He continues only when the output is empty. Backing up each user's data comes next, and then he runs the same command once more immediately before removing the standard package, again going on only if nothing is listed.